# Worked Example: A Shift with No Clock-Out

This hypothetical shows how the instructions in payroll-prep, a skill in Anthropic's small-business plugin (repository anthropics/knowledge-work-plugins), handle one timesheet gap. An employee named Maria has 40 recorded hours, plus one shift with a clock-in and no clock-out.

**The hours are reported as unknown.** The skill bars Claude from supplying an assumed time, so the open shift gets no estimated length.

**A flag is raised.** Shifts with no clock-out are on the skill's anomaly list, alongside items such as duplicate or overlapping entries, rate changes since the last run and PTO beyond the available balance. The flag names Maria, the date and the missing clock-out. Claude does not quietly repair it. Only Maria and the owner know the real answer, and the skill warns that a plausible guess yields a wrong paycheck that still looks right on the report.

**It appears on the run sheet.** That sheet lists each person's hours by type and gross pay, and Maria's flag is attached to her entry. The totals beneath cover hours, gross, employer taxes and contributions if available, cash needed and the pay date.

**The owner decides.** Claude explains what it found and what leaving it would mean, asks what the owner wants, then records and applies the answer. Any other flags get their own separate questions.

**The new total is sent.** Suppose the owner's answer adds five hours and Gusto, the payroll service, is connected. Gusto's `update_payroll` replaces values, so Claude shows the owner "40 → 45" first and, once the run is approved, sends 45 and not 5. If the payroll's roster has not been materialized, one empty `update_payroll` call precedes the real one.